The agent toolset and the Console's Capabilities page are the two control points for `web_search` and `web_fetch` in Claude Managed Agents self-hosted environments. In the toolset, `enabled` switches a tool on or off, while `allowed_domains` / `blocked_domains` narrow the domains it can use. On the Capabilities page, the organization's web settings apply. Both tools execute on Anthropic's servers, which is why the firewall or VPC rules around your sandbox have no effect on them.